**Rollout checklist: Claude Code for an organization with mixed editors**

An administrator preparing Claude Code for a Team or Enterprise plan can work through these four checks.

- [ ] **Match each developer to an editor extension.** VS Code users can stay inside the editor without moving to a terminal, with inline diffs, an integrated terminal, and file context. Users of IntelliJ, PyCharm, WebStorm, or another JetBrains IDE get a diff viewer, selection sharing, and a terminal session.

- [ ] **Confirm the provider path for each surface.** If the organization uses a third-party provider, both editor groups are covered: providers work in the CLI, VS Code, and JetBrains, where the CLI runs in the IDE's terminal. Desktop users need separate attention. Desktop can connect through an LLM gateway, and Claude Desktop on 3P is what runs the Code tab on a supported cloud provider such as Amazon Bedrock or Claude Platform on AWS.

- [ ] **Decide whether the team needs a shared identity.** Claude Tag, available on Team and Enterprise plans, runs `@Claude` as the organization's shared identity. An admin configures its access, so assign that task to someone.

- [ ] **Decide where cloud sessions run.** When cloud sessions must run inside your network, set up a self-hosted environment, which places them on your organization's infrastructure. Setup means deploying runners, and it is likewise limited to Team and Enterprise plans. Tell developers how to use it: they start a cloud session and pick the organization's environment.